**Q: I parsed `plugin_warnings` from Claude's marketplace archive check as a flat list of strings and my code broke. What's the real shape?**

It's nested. In a report from Validate Plugin Marketplace Archive (`POST /v1/organizations/plugin_marketplaces/validate_archive`) in the Claude API, each `plugin_warnings` entry has a plugin `name` and a `warnings` array of objects with `error_code` and `message`:

```json
{
  "name": "name",
  "warnings": [
    {
      "error_code": "marketplace_sync_zipball_symlink_dangling",
      "message": "message"
    }
  ]
}
```

`error_code` identifies the kind of warning, `marketplace_sync_zipball_symlink_dangling` being one example, and more may be added. `message` says what the warning is about and what to do, if anything. Warnings never turn the report's `valid` field false. The endpoint is available only to Claude Enterprise organizations, not to Claude Platform (Claude Console) organizations or those with HIPAA readiness enabled.